**Q: We manage Claude Desktop through a bootstrap server rather than MDM. Is there a setting for the token limit warning, and what do I call it in JSON?**

Yes. Claude Desktop v4.29.0 (2026-10-27) added a managed configuration key described as "Token limit warning", and it takes an integer. The name depends on how you deliver it. In an MDM deployment (a plist or the registry) the key is `inferenceTokenWarningPercent`. In JSON, which covers both a local configuration file and bootstrap remote configuration, it sits under `appearance` with a different name, `tokenLimitWarningPercent`:

```json
{
  "appearance": {
    "tokenLimitWarningPercent": "<integer>"
  }
}
```

Replace the placeholder with your integer. Since your configuration comes from a bootstrap server, the JSON form is the one you need.